**Worked Example: Preparing a Listing with the Turbooffice Plugin**

An agent who uses the Turbooffice plugin in Claude is working on a listing in TurboOffice. The steps below show which part of the plugin covers each request.

**Step 1: Price the home.** The agent asks, "what should we list the Loridans house at?" This is a request for a CMA, which means pricing a home from the sales around it, and it falls to the cma skill. A more direct wording of the same kind of request is "run a CMA on 117 Terrace Dr".

**Step 2: Update the listing.** After settling on a figure, the agent wants the list price changed. That change belongs to the deal skill, which covers the deal itself, its clients and its photos. Adding or reordering photos is deal work as well, and so is moving the deal from one stage to another, putting it in the archive or taking it back out.

**Step 3: Prepare a disclosure.** A disclosure comes from the brokerage's form library. The forms skill handles library forms that no other skill in the plugin composes, a group that also takes in addenda, repair requests, touring or agency agreements and the brokerage's own forms.

**Step 4: Send it for signatures.** The plugin's tools read and change deals and can email clients and teammates, but sending paper for signatures waits for the agent's approval. If the agent later wants to void the disclosure while it is out for signatures, that action needs approval too. Ending an offer and recording a contract are the other two actions that wait in the same way.